**Bash, code execution, text editor and memory in the Messages API**

The bash tool lets Claude request shell commands, which run in a bash session whose state persists from one command to the next. The code execution tool runs Claude's Python and Bash code in a sandboxed container. The text editor tool, defined by Anthropic, covers viewing, creating and editing text files. The memory tool gives Claude a directory of memory files for storing and reading information across conversations. All four are Claude Messages API features.